**Q: Setup's done. How do I keep tasks and memory current in Anthropic's productivity plugin?**

A: Use the update command, which the plugin's `start` skill points users to in two forms. When everything was already initialized, the skill has Claude orient the user with this message:

```
Dashboard open. Your tasks and memory are both loaded.
- /productivity:update to sync tasks and check memory
- /productivity:update --comprehensive for a deep scan of all activity
```

The plain `/productivity:update` syncs tasks and checks memory, while adding `--comprehensive` requests a deep scan of all activity. The report at the end of a first-time setup repeats the pointer, telling the user to run `/productivity:update` to keep things current.